What is the smallest set of permissions for a new service? An administrator at a bakery-wholesale company faces that question for two callers of an order-summary feature: a backend that signs its requests with AWS credentials, and a reporting script that sends a generated key.

On Claude Platform on AWS, both IAM principals (the AWS identities making the calls) need the same three actions, whether they use Signature Version 4 (SigV4) signing or an API key:

- `aws-external-anthropic:CreateInference` on the workspace
- `sts:GetWebIdentityToken`
- `sts:TagGetWebIdentityToken`

The reporting script's principal needs a fourth action, `aws-external-anthropic:CallWithBearerToken`, which allows API key authentication. Using a key doesn't remove the need for the two STS actions. The backend signs with SigV4, so it works with the three shared actions and has no need for the bearer-token one.